**I've always believed a thorough report lists every option. For our Claude API latency work I've got a very long list of possible changes, most of them minor. Include them all, or only the ones I measured?**

Neither version serves the reader. A useful Claude API latency optimization report covers the handful of things that bear on the decision, and it states what is untested.

There are two ways to get this wrong. Padding the list with items that don't matter buries the few that do. Listing only what you measured hides what wasn't tried. Drop the irrelevant entries and keep any untried option that affects the choice, marked as untested. Tags help here: *measured* (timed and checked on your eval), *proposed*, or *quality not checked* (timed at most).